# Bad news at three levels

Trouble in a Claude Managed Agents session with async tools can come from a tool, from the session, or from the connection. A Python SDK client treats each level differently, and little of it ends the turn.

A tool failure belongs to one call. That call waits until it has an answer, so the client catches the exception and still sends a `user.custom_tool_result`, with `is_error` True and the text `f"{call.name} failed: {error}"`. The agent reads this text. An empty return value isn't a failure and is sent as "(no output)".

A session-level problem arrives as a `session.error` event. The agent's scripts can stay open afterward, so the client prints the message and reads on, just as it does after printing the `text` blocks of an `agent.message`. An early stop, such as a refusal, is reported elsewhere, in the idle event's `stop_details.type`.

```python
elif event.type == "session.error":
    print(f"Session error: {event.error.message}")
elif event.type == "session.status_idle":
    if event.stop_details:
        print(f"Stopped early: {event.stop_details.type}")
    return event.stop_reason.type != "requires_action"
```

Those branches sit in the event handler, where returning True means that the turn is over.

A connection problem is sorted by HTTP status. Four codes are fatal, and the exception is raised to the caller. Every other `anthropic.APIError`, and any stream that closes while the turn is still going, leads to a one-second pause and a new connection in the surrounding `while True` loop.

```python
except anthropic.APIError as error:
    if getattr(error, "status_code", None) in (400, 401, 403, 404):
        raise
time.sleep(1)
```

Because `getattr` defaults to `None`, an API error that has no status code falls into the retry path.